A survey company runs 40,000 open-ended answers through a Claude API batch for summarizing. The report says every request succeeded, but a few hundred spreadsheet rows have empty or cut-off summaries.

In a batch, a refused request isn't reported as an errored result. It has `result.type: "succeeded"`, and the refusal shows inside its message, which has `stop_reason: "refusal"` and the same `stop_details` object that a refusal outside a batch has. An importer that only filters on `result.type` lets these through.

The fix is a second check. For each succeeded result, read the message's `stop_reason`. When it's `refusal`, discard any partial `content`, record `stop_details.category` (which can be `null`), and set the request aside for a retry. The refusal-handling code from the company's live requests can read these details unchanged.